Ahead of an annual review, an adviser wants several views of one client's plan: its goals, its portfolios, its projected values and the strategies in it. She checks whether the Conquest MCP Server, the Claude marketplace plugin that connects Conquest to Claude, has tools for retrieving each of these. It does. Its tools for retrieving plan information include these seven:

- `get_plan_data`
- `get_plan_goals`
- `get_plan_insights`
- `get_plan_kpis`
- `get_plan_portfolios`
- `get_plan_projected_values`
- `get_plan_strategies`

Goals, portfolios, projected values and strategies each have a matching tool, and the set also covers general plan data, insights and KPIs. According to its listing, the Conquest MCP Server lets a user pull up a client's plan and check progress toward goals in Claude without context switching.